**Diagnosing a stalled paginated events call**

The paginated events call of Claude Managed Agents, `GET /v1/sessions/{id}/events`, returns immediately by design. If it ever hangs once the headers have come in, check the URL first, since the long-lived streaming endpoint `GET /v1/sessions/{id}/events/stream` was likely requested by mistake. The other likely cause is a stall on the server side. Report the hang, and do not handle it as a problem with client configuration.